The `compaction` block marks the point from which a Claude Messages API conversation resumes after threshold compaction (beta), the feature that summarizes older context at a token threshold. The block contains the summary. The client's job is to append the response, block included, to its messages. In Python:

```python
messages.append({"role": "assistant", "content": response.content})
```

On the next request, the API automatically drops all content blocks that come before the `compaction` block and continues the conversation from the summary.